A bookkeeper at a small insurance agency has just spent twenty minutes with Claude matching a carrier file against booked commissions, correcting it twice along the way. She then says she wants this to be something she can simply ask for, and she dreads explaining it all again.

The build-agent skill, part of Anthropic's Small Business plugin in the GitHub repository anthropics/knowledge-work-plugins, turns repeated tasks into named, reusable skills. Its instructions tell Claude: "Do not re-interview about a task they just walked through." The reason is that "the transcript is the spec." Claude is to extract the specification for the new skill from the conversation that already happened. Her two corrections matter most, because they carry judgment she would never have thought to state. Only when the task was not done in the conversation does the skill have Claude ask for a description.